**The agent refused and a script is still open. If I reply right away, what do I gain and what do I lose?**

On the primary thread of a Claude Managed Agents session with async tools (beta), the agent can read your message before the open scripts end, so you don't have to wait for them. That matters because new calls fail, with no event, until the agent gives a response that isn't a refusal. What you can lose is the record. A refusal is reported only by an idle event, which means nothing reports it while a script works. If the agent reads a message before that idle event comes, no event reports the refusal at all.